After fifteen years in vim, Anders leaves insert mode by tapping `j` twice and replaces a character with `s` without thinking. In Claude Code's vim mode those habits failed him: stray letters landed in his prompts, and he had to reach for the Escape key.

Two releases covered both habits. Claude Code 2.1.208 (July 14, 2026) added the `vimInsertModeRemaps` setting, which maps two-key insert-mode sequences like `jj` to Escape in vim mode. Claude Code 2.1.211 (July 15, 2026) changed `s`, which substitutes a character, and `S`, which substitutes a line, to work in NORMAL mode, matching vim's behavior.

Anders runs `claude --version` and updates to 2.1.211 or later so that he has both changes. He then uses `vimInsertModeRemaps` in his settings to map `jj` to Escape and uses `s` and `S` from NORMAL mode.